**One IAM action covers a route and its `anthropic-beta` variants**

A route's IAM action on Claude Platform on AWS authorizes that route whether or not the request carries the `anthropic-beta` header. Beta variants of a route have no separate action in the `aws-external-anthropic` namespace. A principal allowed `CreateFile`, for example, is authorized for `POST /v1/files` with the header present or absent, and `CountTokens` works the same way for `POST /v1/messages/count_tokens`.